**Where does Claude for M365 keep my old chats, and what's in them?**

Claude for M365 keeps them on your own device, in `claude-chat-history`, an IndexedDB database in the browser storage of the webview that Office provides. It holds conversation transcripts with their titles and timestamps. A transcript is more than the messages you typed: it includes the document, email, and calendar content that Claude read. Each saved conversation also records the name, type, and size of every attached file. In Excel, Word, and PowerPoint, it keeps the document's file path or URL too. The database is scoped to one user, one organization, and one Office app.